**The toggle is on, but nothing has been bought**

Sam, a podcast producer on Claude Pro, flipped the switch in his settings to keep working past his plan's limits and assumed he was done. He never added any balance.

The switch enables usage credits, the pay-as-you-go option for paid Claude plans (Pro, Max, and Ultra), but Sam also has to purchase credits to cover usage beyond his plan's limits. In **Settings > Usage**, he clicks "Buy usage credits," chooses the amount he wants to purchase, and clicks "Continue."

The expiration date for the purchase is shown before he confirms, so he can check it against his production schedule. Credits purchased on or after December 7, 2026 generally expire 12 months after the purchase date, though dates may vary in certain countries.